**Two ways to remove a Linked billing app**

A developer who wants to retire an app built on Linked billing, part of the Claude Platform OAuth beta, has two places to do it in the Claude Console. From the list on the **OAuth apps** page, the row menu for that app contains **Delete**. From inside the app, open **Settings**, clear pending edits by saving or discarding them, and find **Danger zone**, where the button and its confirmation are both labeled **Delete app**. Deletion is irreversible and unlinks every customer.